**Keeping configuration where it belongs**

Viktor, a Linux user, keeps a tidy home folder and wants Claude Code's configuration in a location of his choosing. He has been holding things together with symbolic links.

Two environment variables relate to Claude Code's configuration directory. Version 1.0.6 (June 2, 2025) made `CLAUDE_CONFIG_DIR` respected everywhere, so on that version or later he can set it before launching:

```
export CLAUDE_CONFIG_DIR="$HOME/dotfiles/claude"
claude
```

Version 1.0.28 (June 24, 2025) added `XDG_CONFIG_HOME` support for the configuration directory, which suits a machine that already defines that variable for other programs.

Viktor runs `claude --version` first. `CLAUDE_CONFIG_DIR` needs 1.0.6 to be honored throughout Claude Code, and `XDG_CONFIG_HOME` support needs 1.0.28.